An unknown key is fatal at startup for the proxy of a Claude Enterprise MCP tunnel stack: the proxy refuses to run while one is present. The component in question is `mcp-proxy`, which is separate from any forward proxy. Its settings are `routes`, `log_level` (`debug`, `info`, `warn` or `error`, with `info` as the default), and three keys nested under `upstream`, written in dot notation as `upstream.allowed_ips`, `upstream.tls.ca_file` and `upstream.tls.include_system_cas`.